**Q: Besides the entry itself, what do I get back from the finance plugin's journal-entry skill?**

The journal-entry skill in Anthropic's finance plugin (anthropics/knowledge-work-plugins) tells Claude to deliver five outputs, of which the formatted journal entry is the first. The other four are the supporting calculations, a comparison to the prior period entry of the same type if one is available, any items flagged for review or follow-up, and instructions for posting. Those posting instructions cover manual entry or an upload format for the user's ERP. Before anything is posted, the skill says, qualified financial professionals should review the entry.